**`allowedTools` option**

`allowedTools` is a `string[]` in the `Options` object that the TypeScript Agent SDK's `query()` accepts, and it defaults to `[]`. Tools named in it are auto-approved, apart from the calls that still need approval. It is not a restriction: Claude can still call the session's other tools, and blocking one takes the `disallowedTools` option. Listing one of the task-tracking tools here also makes Claude Code opt the session in to them.

```typescript
import { query } from "@anthropic-ai/claude-agent-sdk";

for await (const message of query({
  prompt: "Hello",
  options: { allowedTools: ["Bash"] },
})) {
  console.log(message);
}
```